**Colored stripe down the left edge of a card: allowed under the anthropics/skills pptx rules?**

No. The pptx skill in Anthropic's anthropics/skills repository tells Claude never to add decorative color bars or accent stripes, on the grounds that they "read as AI-generated filler". A thin stripe along one edge of a card or content block is named explicitly, and so are three relatives: header or footer bars spanning the slide width, vertical sidebar stripes down one edge of the slide, and "single-side borders" on rectangles.

When a card needs to stand apart from its surroundings, the skill recommends a subtle background tint, a drop shadow or an icon instead of an edge stripe.